Brief-section-drafter, a skill in the litigation-legal plugin of Anthropic's claude-for-legal repository, describes a statement of facts as "advocacy through selection and sequence, not argument." The statement runs chronologically unless there is a reason to depart from that order. Framing comes from choosing which facts lead, which get a single line, and which are left out because they are neither necessary nor helpful. To show the boundary, the skill says that "The contract unambiguously required X" is argument, while "The contract stated 'X.'" is fact.